**I already have a Claude account. Is that all I need to add a connector, or are there other requirements?**

You need two things. The first is a Claude account, signed in at claude.ai or in the Claude desktop app. The second is an account with the service you're connecting, since a connector is a link between Claude and an outside app such as a calendar or issue tracker.

That outside service is run by its own provider, and the provider may require its own account or a paid plan. Some connectors let you sign up with your Claude account while you connect. On Team and Enterprise plans there is a further step: an Owner adds the connector for the organization before members connect.